To see how many connector calls succeeded in Cowork sessions hosted in the cloud, in Anthropic-managed environments and not on a user's machine, look at user activity in the Claude Enterprise Analytics API. Two cautions apply: the newest available day may be understated until the following day's data lands, and most such calls are absent for dates earlier than November 9, 2026. The field is `connectors_used_count`, in both `chat_cowork_unified_metrics.sessions` and `cowork_metrics`.